**Blocking HTTP hooks from an Agent SDK application**

An Agent SDK application can stop HTTP hooks from running, or keep environment variables out of their headers, apart from URLs or variables named in some other settings source. Neither restriction applies once the administrator enables a plugin or defines `hooks`, and an administrator's managed settings can also cause Claude Code to ignore host-supplied policy. The method, available from TypeScript Agent SDK v0.3.309 or Claude Code v2.1.309, is an empty list in `managedSettings`: `httpHookAllowedEnvVars` for headers and `allowedHttpHookUrls` for URLs. Lists with entries are ignored there.

```json
{ "httpHookAllowedEnvVars": [], "allowedHttpHookUrls": [] }
```